To avoid being stopped when a five-hour session limit or a weekly limit is hit, a subscriber on a paid Claude plan can have requests move over to pay-as-you-go pricing. The feature that does this is usage credits, enabled in Usage settings. The extension has its own boundaries: requests stop once spending hits the monthly spend limit, or once the credit balance is exhausted and auto-reload is switched off.